**Code execution environment: three capabilities for Skills**

The code execution environment is where Agent Skills run, and it gives Claude three capabilities:

* access to a filesystem
* bash commands
* the ability to execute code

A Skill is a directory within that filesystem, holding `SKILL.md` and any bundled reference files or scripts. Claude navigates this directory as it would any other filesystem, so the file paths that an author writes matter.